**Decision guide: permission policies across platforms**

Permission policies in Claude Managed Agents determine which tool calls can run. The three policies are `auto` (the server allows, denies or asks you), `always_ask` (every call waits for approval) and `always_allow` (no check).

**Is the feature offered on my platform?** It is in beta on four: the Claude API, Claude Platform on AWS, Claude Models on Google Cloud (Anthropic managed) and Amazon Bedrock. Each of them covers all models, so model choice within Managed Agents doesn't affect access.

**Do I have to switch it on?** No separate switch exists, since policies are always on in the Managed Agents API. The required beta header is `managed-agents-2026-04-01`.

**Can I rely on defaults?** That depends on where the agent runs. This table shows what a toolset gets when no policy is sent.

| Toolset | Claude API | Amazon Bedrock |
| --- | --- | --- |
| Agent toolset | `always_allow` | `auto`, or `always_ask` where `auto` isn't available |
| MCP toolset | `always_ask` | `auto`, or `always_ask` where `auto` isn't available |

An agent definition that omits policies can therefore behave differently after a move between the two. On Bedrock, agent toolset calls that ran unchecked on the Claude API may be denied or may wait for approval. Setting the policy in the agent's `tools` configuration avoids depending on a default.

**What data handling applies?** Managed Agents isn't eligible for zero data retention (ZDR), apart from self-hosted Managed Agents under Legacy ZDR. It isn't eligible for HIPAA either, and that status covers every sub-feature, permission policies included.